**Should 404s go back on my Compliance API work queue?**

*I run a worker that processes resources through the Claude Compliance API. Every failure gets requeued, and some 404s now circle forever.*

Most of those items should be dropped. A 404 Not Found from the Compliance API is usually not retryable. When the message names a resource, it generally means that the resource was deleted or never existed, so take it out of your processing queue.

"Usually" matters here, because some 404 responses are exceptions that signal something other than a missing resource. Have the worker read the error body before discarding anything, rather than treating every 404 as a deletion on the status code alone.